`platform_file_content_downloaded` is the activity type that the Compliance API's Activity Feed writes for `GET /v1/files/{file_id}/content` in the Claude Files API. Two related types exist: `platform_file_uploaded` for `POST /v1/files` and `platform_file_deleted` for `DELETE /v1/files/{file_id}`. These entries cover operations from the Claude Console, a CLI sign-in or a Developer API key, and only while the organization's Compliance API is on. Listing files and retrieving metadata create no entries.